# Code review: pinned effort in a Claude for Foundation Models app

**Context.** A Swift app uses the beta Claude for Foundation Models package (OS 27 betas) to call Claude through Apple's Foundation Models framework. The author wants extra effort for one hard planning request and submitted this change:

```swift
let model = ClaudeLanguageModel(name: .opus5_5, auth: auth, fixedEffort: .xhigh)
let session = LanguageModelSession(model: model)
```

**Comment 1: the scope is wider than the goal.** `fixedEffort:` pins a Claude effort level on every request made with this model value. It also overrides the framework's per-request reasoning hints, so hints set elsewhere for this model lose to `xhigh`. Keep the argument only if all requests should run at that level.

**Comment 2: a per-request route exists.** The author noted that the framework's named reasoning levels top out at high. That is correct, but a custom reasoning level can name the Claude effort. Passing `.custom("xhigh")` or `.custom("max")` maps directly to that effort for a single request. Drop the pin and use a custom level on the planning request:

```swift
let model = ClaudeLanguageModel(name: .opus5_5, auth: auth)
```

**Comment 3: know what unpinned requests get.** A request that sends no effort runs at the model's default level, chosen by the Claude API. Defaults differ by model, so changing the constant passed to `name:` can change the effort of those requests.

**Comment 4: recheck the level if the model changes.** The effort used has to be one that the model accepts. Each `ClaudeModel` declares its subset of `low`, `medium`, `high`, `xhigh` and `max`, and certain models accept no effort setting whatsoever.